**Q: The worker agents in my Claude API fan-out send back long stories about what they tried. Is there a known-good system prompt for tighter output?**

The Python orchestration mode example gives each subagent this one:

```python
subagent_system = (
    "You are one agent in a larger parallel fan-out, assigned a single subtask. "
    "Investigate it directly, using bash to check facts rather than guessing, and finish "
    "by calling report_findings exactly once. Return findings, not narration."
)
```

The first sentence sets the role: one agent among many, with one subtask. The rest gives four instructions. The agent should investigate directly, check facts with the bash tool instead of guessing, finish with a single call to `report_findings` (the example's tool for a summary plus a list of findings), and return findings without narration. That final sentence addresses your complaint.